**Code review: a member sync job on the Claude Admin API**

The job under review copies members and roles from an HR system into a Claude Console organization. It sends these requests, with paths relative to `https://api.anthropic.com/v1/organizations`:

```
POST   /invites
POST   /users/{user_id}
DELETE /users/{user_id}
POST   /workspaces/{workspace_id}/members
POST   /workspaces/{workspace_id}/members/{user_id}
DELETE /workspaces/{workspace_id}/members/{user_id}
```

**All six are sensitive actions.** That is the Admin API's term for requests that can change access, weaken protections, or move data. The first three invite a person, change an organization role and remove a member. The last three add someone to a workspace, change a workspace role and remove a workspace member.

**The credential has two conditions.** The job sends a service account key. An API key can manage admins only when an admin has enabled the exception that lets API keys perform sensitive actions, and for a service account key or personal key the linked account also has to be an admin. Please confirm whether both hold here.

**Admin handling needs explaining.** If the credential can manage admins, the sync is able to delete them or demote them. The change description should say what the job does when an HR record disagrees with an admin's current role.

**One error needs its own branch.** A request that would leave the organization with no admin returns 400 with `cannot_remove_last_rbac_role` in `error.details.error_code`. The job should report it, since someone else must be made an admin before that request can go ahead.